Five cents per million input tokens and 25 cents per million output tokens is the asynchronous rate for Claude Haiku 5.5 on the Batch API, provided the prompt has no more than 100,000 tokens. Longer prompts on that model are billed at $0.25 input and $1.25 output. A cost estimate for Haiku 5.5 therefore needs each request's prompt length. Claude Haiku 4.5 needs no such check, because its only batch price is $0.50 input and $2.50 output per million tokens.